A biotech firm's release tracker matches Claude plugin builds by version label. It cannot find `"v1.4.0"`, shows a blank for the build labeled `"latest"`, and sees one label on two uploads.

In the Plugins API for Claude Enterprise organizations, `manifest_version` is the declared `version` with one leading `v` or `V` removed, so `"v1.4.0"` reads `"1.4.0"`. It is `null` in these cases:

- What remains does not start with a digit, as with `"latest"`.
- There are more than 64 characters.
- There are characters other than ASCII letters, digits, `.`, `+`, and `-`.
- The plugin version's `version` was not recorded.

An upload is never refused because of its `version`, and `manifest_version` is not unique, so repeated labels are possible. The tracker should match builds on version IDs, which are prefixed `pluginver_`, and display `manifest_version` as a label.